**Q: All the tools in Anthropic's Agent SDK workshop return fake data. Won't I have to rewrite my agent once I hook up real systems?**

You won't. In the Claude Agent SDK for Python, tools are defined with the `@tool` decorator, and that contract is the same whether the tool returns mock data or calls a real API. Going to production means swapping the mock implementation for a real API call, and the agent code doesn't change.

The mock data is deliberate. The workshop is about SDK patterns rather than integrations, so nobody spends half the session getting Salesforce or Jira credentials working. It is also more reliable, since real APIs flake, rate-limit and change.